**The per-channel memory budget in Claude Tag**

The per-channel memory budget limits how much Claude Tag, which is Claude working in Slack, can keep saved for one channel. Long entries crowd out everything else in that memory, so saved instructions should be short. A one-line rule such as `remember for this channel: always post reports as a table` fits well. A longer playbook belongs in a repository that Claude can read.